`registration_pending` is the `error_code` on a 503 response from Create Plugin (`POST /v1/organizations/plugins`) in the Claude Plugins API for Claude Enterprise organizations. It means the Plugin and its version were stored, with their IDs given in `details`, but they are not yet usable in claude.ai. Do not retry the create, because the retry would return `plugin_name_taken`. Create a version on the stored Plugin instead, which completes it.